**`tool_addition` tools on a message thread**

`tool_addition` is the block that defines a custom tool partway through a conversation, as part of mid-conversation tool changes (beta) in the Claude Messages API. Calls to a tool defined this way can be async. Message threads, used through `thread`, are the exception to watch: on a thread, expect a running result (call still in progress) or a late result (sent afterward) for that tool to come back as a 404 error with the code `thread_not_found`.